A DevOps contractor has confirmed that usage reporting is switched on for a client's AI coding tool, yet the metrics store it should feed shows nothing. He suspects the fault lies in the collection setup.

When Prometheus shows no data despite Claude Code telemetry being enabled, the troubleshooting guide in Anthropic's anthropics/claude-code-monitoring-guide repository gives three checks. First, confirm that the Docker containers are running:

```bash
docker-compose ps
```

Second, verify that Prometheus can reach the OTEL (OpenTelemetry) collector:

```bash
curl http://localhost:8888/metrics
```

Third, check for firewall issues blocking port 4317. Two ports are therefore involved in his checks: 8888 in the `curl` command that tests the collector, and 4317 in the firewall check. The repository's Docker Compose and metrics collection setup lives in `docker-compose.yml`, `prometheus.yml` and `otel-collector-config.yaml`.